**Which event reliably ends a streamed message?**

An application that renders replies from Claude Agent SDK stream events needs a signal that a message is over, including when the stream breaks mid-message. Waiting for `content_block_stop` or `message_delta` is unsafe there, because either one may never arrive on a cut stream. With partial messages enabled and an SDK that bundles Claude Code v2.1.290 or later, the event that still arrives for the cut message before the turn finishes is `message_stop`. Earlier Claude Code versions did not give that guarantee.